# Test plan: which inherited prompts still earn their place on Claude Opus 4.8

Prompts written for earlier models often hold workarounds. This plan checks three kinds against Claude Opus 4.8 by running the same tasks with and without each one.

| Inherited text | What to try | Why |
|---|---|---|
| Forced status rule, such as "After every 3 tool calls, summarize progress" | Remove it | Claude Opus 4.8 supplies more regular, higher-quality updates during long agentic traces |
| Lengthier snippet from the frontend-design skill | Swap in more minimal guidance | Claude Opus 4.8 needs less prompting than previous models to avoid generic design |
| Style prompt for long-form writing | Re-evaluate it against the new baseline | Prose style might shift, as with any new model |

**Test 1: progress updates.** An agentic trace is the sequence of steps and tool calls in a multistep task. Run a long one without the status rule and read what the user would see. If the updates run too long, too short or cover the wrong things, describe the desired update explicitly in the prompt and provide examples.

**Test 2: front ends.** Anthropic recommended the longer frontend-design snippet for earlier models as a guard against the look that users call "AI slop." Generate the same pages under shorter guidance and compare. Claude Opus 4.8 produces distinctive, creative front ends with less of it.

**Test 3: voice.** This test matters when a product relies on a specific voice. Claude Opus 4.8 tends toward a direct, opinionated style with sparing emoji and minimal validation-forward phrasing. Generate long-form samples, hold them against the product's voice, and adjust the style prompt where the two differ.